**Q: How do I stop a loop in Claude Code? I figured Escape was the answer for all of them.**

The method depends on the kind of loop. Loop runs a prompt on an interval between turns, and that interval is either self-paced or fixed. For a self-paced loop, pressing Escape while it waits for its next run stops it. A loop on a fixed interval behaves differently: it keeps running until you ask Claude to cancel it or until seven days pass. If you set a fixed-interval loop to poll a deploy and the deploy has finished, tell Claude to cancel the loop.